A broken corporate launcher does not cause Claude Code to fall back to running without it. If the script can't run, or the configured value is unusable, the affected process doesn't start, and for an unusable value Claude Code says why. This refusal doesn't apply on Windows, where processes start unwrapped because the variable is ignored. The launcher, a script that applies an organization's sandbox, network controls or credential injection, is configured with `CLAUDE_CODE_PROCESS_WRAPPER` from v2.1.208 or with the `processWrapper` setting from v2.1.210.